A freshly opened terminal does not carry over a Claude API key that was exported in an earlier shell session, because the `export` command covers only the session where it ran. Running it again in the new shell restores access:

```bash
export ANTHROPIC_API_KEY="sk-ant-..."
```

From that point, programs written with an Anthropic SDK and commands of the `ant` command-line tool find the key on their own. The environment variable they both look for is named `ANTHROPIC_API_KEY`.